**I work at the bench and have never used AI. Is the Claude Academy science course for me?**

*I assumed anything called "AI Fluency for Scientists" would be for computational people who already work with these tools. I run wet-lab experiments. Should I skip it?*

Don't skip it on those grounds. AI Fluency for Scientists (beta) on Claude Academy is written for working scientists in the life sciences, and that audience covers three kinds of work: bench, computational and clinical. Bench scientists are named alongside computational ones, so you fit. Prior AI experience isn't needed either, which means a researcher who has never worked with an AI tool can begin at the first lesson.